The review-reputation skill in Anthropic's Small Business plugin gives a three-step rule for an unfair or false review: stay calm, correct the one factual point, and stop. Its good example reads: "We don't have a record of a service call at this address, so this may be a mix-up with another company. If we did work for you, call me at 555-0142 and I'll sort it out. — Ray". According to the skill, the reply is really written for the next customer, not the reviewer.